Midway through a task, a data engineer sees a message under the spinner while Claude is responding in Claude Code. It mentions a company plugin and an install command. He wonders whether something was just added to his setup without his say.

Nothing was installed. The message is a spinner tip from plugin relevance, the Claude Code feature that suggests plugins from an organization's allowlisted marketplace. It appears when one of the plugin's signals, which are patterns tested against the session, matches and the plugin is not already installed. The tip shows the `/plugin install` command so that he can run it himself.

The same match pins the plugin to the top of the Discover tab in `/plugin`, so he can also find it there. Claude Code does not install the plugin automatically, and if he ignores the tip the plugin stays uninstalled.